Every time CI goes red, a mobile developer copies the failure log into the chat and asks Claude to repair it. She does the same with her teammates' review remarks.

**Auto-fix** in the Code tab of Claude Desktop replaces that routine. She finds the pull request in the **Changes** card of the session details panel, opens the **⋯** menu beside its title, and turns on **Auto-fix**. Claude then fixes failing checks.

In a local, SSH, or WSL session, Claude also addresses new review comments left by someone other than her. The comment's author must have push access to the repository or be a GitHub App, so a remark from an outside visitor without push access doesn't qualify. Pull request monitoring requires the GitHub CLI (`gh`), installed and authenticated on her machine.